**How to build a Google Slides deck with Claude and edit it live**

Claude can create and edit Google Docs, Sheets, and Slides files in a pane next to the conversation, using separate Google Docs, Google Sheets, and Google Slides connectors.

1. **Use a supported setup.** The live pane runs on Claude on the web in Chrome, or on Claude Desktop when its built-in browser is on. In any other setup, the file card's "Open in Google" option takes you to the file in your regular browser.

2. **Name Google in the request.** Write something like "make a Google Slides deck from these notes," or paste a link to a Google file that already exists. A request for a deck or document that never mentions Google produces a downloadable local file instead.

3. **Sign in if the pane asks.** Changing the file goes through the connector, but showing it requires the pane to have its own Google session. Use the same Google account you connected to Claude.

4. **Work alongside Claude.** You can keep editing while Claude edits. Before each change, Claude re-reads the file's current content. When the file is busy with many edits, review the result afterward.

5. **Plan around two Slides limits.** Claude cannot add charts to Google Slides, so don't ask it to insert one into the deck. Claude's Slides edits also may not show up live in the pane, which means a change you requested might not be visible there right away.